**Claude Platform OAuth is a Beta Service**

Claude Platform OAuth, the basis for Linked billing (billing Claude API requests to a customer's Claude organization), is a Beta Service. That term means prerelease software. It is provided under the developer's agreement with Anthropic, such as the Commercial Terms of Service, and under the Service Specific Terms. During the beta, endpoints, parameters and behavior can change, and the service might not be suitable for production use.